`user.define_outcome` acts as the start signal as well as the definition of the goal. When a session in Claude Managed Agents (beta) receives this event, which describes the desired end result and supplies the rubric for grading it, the agent begins working immediately. Sending an additional user message event to prompt it is not required.